A GCC-High tenant deploying the Claude add-in for Outlook needs nothing beyond the usual keys: those of its cloud provider, `entra_sso=1` and its own Entra app's GUID.

```bash
node "${CLAUDE_PLUGIN_ROOT}/scripts/build-manifest.mjs" outlook manifest-outlook.xml \
  <provider keys> entra_sso=1 graph_client_id=<your-app-guid>
```

For a US Gov DoD tenant, one more setting is appended to that line: `graph_cloud=us-gov-dod`. Both manifests are produced by `scripts/build-manifest.mjs` in the claude-for-msft-365-install plugin.